Kwame, an agricultural economist, began a crop-price analysis cautiously, having Claude ask him before it used new tools or opened new sites. An hour in, he is comfortable with the direction and wants fewer interruptions. He wonders whether he must begin a fresh chat, or reselect his preference with every message.

Neither is needed in Claude Science, where Claude writes and runs code to analyze data. The permission setting in the message box, **Auto** or **Manual**, covers the conversation as a whole, and it can be changed whenever the user likes. Kwame switches from Manual to Auto partway through. Claude then keeps working without stopping to ask about each step, while automated safety checks run before most actions. If he later wants to be consulted on new tools and sites again, he can return to Manual.